**Long context and cache misses in Claude Code**

Long context and cache misses are two reasons usage climbs in a lengthy Claude Code session. Long context matters because Claude reads the full conversation on every request, and each batch of tool results begins another request. Prompt caching lets Claude Code re-read that history at the cached token rate, yet a one-line question in a session open all day still draws usage for the whole conversation. A cache miss follows a break longer than the cache lifetime: the next request reprocesses the full context.